# Troubleshooting: an agentic search evaluation scores below Claude's published results

**Applies to:** Python harnesses on the Messages API that run DeepSearchQA, BrowseComp or similar questions. The fixes follow the Claude Cookbook harness of June 25, 2026, which tests `claude-sonnet-5-5`.

**Start with the configuration.** Third-party evaluations often come in low because of how the harness is set up. Parameters that are irrelevant to a brief chat carry real weight once the agent runs 30+ tool calls over hundreds of thousands of tokens.

**Symptom: a streamed request times out before any output arrives.**
With server-side tools, the sandbox can be busy for many minutes ahead of the first token. Raise the read timeout to 60 minutes:

```python
client = anthropic.Anthropic(
    max_retries=20,
    timeout=anthropic.Timeout(5.0, read=3600.0, write=600.0, pool=600.0),
)
```

For a stream, this value is a ceiling per event, not for the full response, so its effect is confined to the gap before the first event.

**Symptom: sandbox code times out in the middle of one big search loop.**
Check the version of the code execution tool. `code_execution_20260521` comes with a tool prompt that discloses the per-cell wall-clock limit, which leads the model to divide long-running searches among shorter cells.

```python
{"type": "code_execution_20260521", "name": "code_execution"}
```

**Symptom: the grader cannot isolate the final answer.**
Change the user prompt. Put the question in `<question>` tags, and tell the model that its plan may be as long as needed and that running many searches is fine. Then ask for a short, concise answer in `<result>` tags, with commas between multiple answers. The grader extracts that tag cleanly.